**A session update is rejected after adding a domain to a web tool**

Updating a Claude Managed Agents session to give an enabled web tool one more domain can return a 400 error when the environment uses `limited` networking. Session creation is subject to the identical check, in force since October 7, 2026. Say the new domain is `docs.example.com` and the environment's hosts are `["example.com"]`. That host entry covers only the exact host, as any entry does unless it begins with `*.`. The rule being broken is that `allowed_domains` must stay within `allowed_hosts`. Removing the domain from the first list or adding the host to the second resolves it.